**Turning Publishing off in a Claude organization**

Publishing, the setting for user submissions of skills and plugins on Claude Team and Enterprise plans, deletes nothing when switched to "Off". Items already published stay in the organization library until an owner removes them, and shares with specific people or groups are unaffected. A publish that was in progress at that moment is stopped, and its author needs to publish it again.